**Risk classes for Claude API latency levers**

A latency lever on the Claude API is a change made to shorten a wait, and its class depends on what it puts at risk. Request and display settings aim to leave the model's abilities as they are. Loop and output changes alter what the model sees or what it writes. Tradeoffs give up dollars, capability or answers in return for seconds. Every class still has to pass the workload's eval.